Support agents at a furniture retailer paste the same reminder about tone and return rules each time they ask Claude something in their Slack channel. A developer wants that guidance to be permanent.

The `instructions` setting of the Claude Tag API (beta, for Claude Enterprise organizations only) holds standing guidance that Claude reads in every session. It accepts text of up to 8,192 characters, counted after leading and trailing white space is trimmed, so a trailing newline from a template file doesn't count against the limit. The developer stores the reminder with Update Slack Channel:

```json
{"settings": {"instructions": "Keep replies short. Quote the return window when discussing refunds."}}
```

In claude.ai this setting appears as **Channel instructions**. A Bundle also has instructions, labeled **Instructions** in claude.ai, but those are separate from the Claude Tag settings.